Instructors at a driving school book lesson cars through Claude. Copying the renewed certificate to the second machine is a chore on one person's calendar, and that person is leaving for a long holiday.

On a Claude Enterprise MCP (Model Context Protocol) tunnel with several Docker Compose hosts, a missed copy has a direct cost: requests fail when a copy of the server certificate expires. When the setup component issues the certificate, only the first host renews it, about every 60 days, and an added host keeps its old copy until someone replaces it.

The school needs an alert on the certificate expiry date of every host. Whoever responds copies `data/tls.crt` and `data/tls.key` from the first host, sets owner `65532` and mode `0600`, deletes any transfer copy, and creates both containers again.